**Q: What happens in modernize-verify's fresh-input check if one side writes no file, or the old system rejects an input? And does re-running wipe my approvals?**

The Code Modernization plugin's `modernize-verify` command covers all three cases in its fresh-input check, which compares legacy and new code on inputs development did not use. If a side legitimately writes no file, Claude saves an empty one so a person can approve the difference. If the legacy refuses an input, Claude finds out why by running its loader by hand, leaves the input out and lists it with the reason in `leftOut` in `test-runs.json`, for example `"F17: the legacy loader refused it (duplicate keys)"`.

Approvals survive. On a re-run Claude keeps `fresh-cases.json` and any `approvedDifference` a person added, and adds new inputs.